Each item in `limits`, a list carried by every group in Claude's Rate Limits API (part of the Admin API), pairs a limiter with a number. `type` identifies the limiter, with examples including `requests_per_minute`, `input_tokens_per_minute` and `output_tokens_per_minute`. `value` is the limit configured for it. The figures below come from a sample response for a model group.

```json
{
  "limits": [
    { "type": "requests_per_minute", "value": 4000 },
    { "type": "input_tokens_per_minute", "value": 10000000 },
    { "type": "output_tokens_per_minute", "value": 800000 }
  ]
}
```